A `thinking` block is not guaranteed in a streamed Claude API response. This block carries the summary of Claude's reasoning when the request includes `thinking={"type": "adaptive", "display": "summarized"}`, as in a Python SDK request to `claude-opus-5-6`. Claude can skip thinking, and the stream then begins with a `text` block holding the answer. Code that streams thinking summaries should read the type from each `content_block_start` event instead of assuming that the first block contains a summary.